**Handling model-written addresses in a browser driver**

An address such as `example.com` arrives at your driver without a scheme, and the driver should prepend `https://`. One that starts with `file:`, `data:`, `javascript:` or `view-source:`, or any other scheme you have no intention of opening, should be refused. The driver's reading of the address and your `url_policy`'s reading need to match. This work falls to you because the Anthropic Python SDK hands the browser toolset's `navigate` member its `input.url` unchanged, which can also be `back`, `forward` or `reload`.